**Q: My triage agent needs a short progress note on each call. Can I include one without giving up prompt caching?**

You can. Put it at the end of the newest user turn, after the last cache breakpoint (the marker for where the cached prefix ends). The cached content before it then stays unchanged.

Anthropic tried this placement on August 18, 2026, with a 20-issue triage job on Claude Sonnet 5 and the 5-minute cache. With a 25-token status line there, three runs averaged $0.59 USD, ranging from $0.55 to $0.61 USD, and a later re-run of the same configuration gave $0.61 USD. The same line at the front of the system prompt averaged $4.24 USD per run.